Suppose your code sits in a GitHub repository and you want Claude Code to carry on with a task once your phone is back in your pocket. The option that fits in the Claude mobile app (iOS and Android) is a cloud session. What you connect to in that case is a session hosted on cloud infrastructure, and by default Anthropic manages that infrastructure. Using it requires a claude.ai account.